# Troubleshooting: a `success` result arrives with `is_error: true` (TypeScript Agent SDK)

**Symptom.** An application built on `@anthropic-ai/claude-agent-sdk` receives a `success` result message at the end of a run, yet `is_error` on that message is `true`.

**What to inspect.** Open the `permission_denials` array on the result message. Each entry is an `SDKPermissionDenial`, a record of one tool use that was denied:

```typescript
type SDKPermissionDenial = {
  tool_name: string;
  tool_use_id: string;
  tool_input: Record<string, unknown>;
  auto_mode_unchecked?: "no_check_in_session" | "no_verdict";
};
```

The first three fields identify the call: which tool it was, the ID of the tool use, and the input it was given. The fourth is optional, and it is the one linked to this symptom. A `success` result can carry `is_error: true` when any entry in the array has `auto_mode_unchecked`.

**What the field means.** Auto mode has a safety check that gives verdicts on tool calls. When auto mode denies a call without such a verdict, `auto_mode_unchecked` gives the reason:

- `"no_check_in_session"` means that the check does not run for this session at all.
- `"no_verdict"` means that the check returned no verdict for this particular call.

The field requires Agent SDK v0.3.337 or later.

**Listing the affected calls.** Pass the `permission_denials` array to a helper such as this one:

```typescript
function logUnchecked(denials: SDKPermissionDenial[]) {
  for (const d of denials) {
    if (d.auto_mode_unchecked) {
      console.log(d.tool_name, d.tool_use_id, d.auto_mode_unchecked);
    }
  }
}
```

**Changing the flag.** If these denials should not mark the result as an error, set the environment variable `CLAUDE_CODE_DISABLE_UNCHECKED_ACTIONS_ERROR` to `1`. With that setting, `is_error` stays false.